**"Always allow" permission rules in Claude Code 2.1.211**

"Always allow" permission rules are the approvals that a Claude Code user saves so that they keep applying. Version 2.1.211 of Claude Code, Anthropic's agentic coding tool, changed where these rules are stored: they save at the repository root. As a result, an approval granted while working in a git worktree, an additional checkout of the same repository, persists across sessions and across worktrees.